To begin guided modernization of a legacy codebase such as a COBOL system or a monolith web app, a user of one Claude marketplace plugin enters this command first:

```
/modernize
```

It opens the process that leads through an assessment and an approved plan to an upgrade, a rewrite or a rebuild. The command belongs to the Code Modernization plugin on claude.com.